**The Resumable Messages batch loop in four steps**

Resumable Messages (beta header `resumption-2026-10-08`) finishes a long Claude turn through Message Batches with a cycle:

1. Let the batch end.
2. In the message of every `succeeded` result, look for `resumption` inside `stop_details`.
3. Where it is present with `type` equal to `available`, take its `token` and send it back in a new batch.
4. Run the same check on the new batch's results, and keep cycling until the turn ends.